**Q: Why does the legal-clinic setup care what kind of law we practice? We do housing and some family matters.**

Practice area determines which templates Anthropic's legal-clinic plugin uses. Part 1 of the `/legal-clinic:cold-start-interview` skill asks for it because the answer feeds `/client-intake` and `/draft`, and each area has its own intake template and document templates. The skill calls it the key that switches between an immigration-clinic workflow and a housing-clinic workflow.

The options offered are immigration, housing, family law, consumer protection, criminal defense, civil rights or other. You can name both housing and family law, since the interview allows several areas and notes that many clinics handle overlapping issues.